`ant beta:sessions connect` attaches an interactive terminal to a Claude Managed Agents session, which is one running agent instance. It requires version 1.32.0 or later of the `ant` CLI.

```bash
ant beta:sessions connect <session_id>
```

Once attached, a developer can follow the session live, send messages, interrupt it, and allow or deny tool calls that are waiting. Adding `--web` opens the Console session viewer from a local server instead. Because the command needs a real terminal, scripts use `ant beta:sessions:events stream` and `send`.